Someone who wants the scheduled Sentry triage report posted to Slack needs a webhook that reacts to `session.status_idled`, followed by a download of the report and a Slack post. The production notes in `managed-agents/sentry/skill.md` (anthropics/claude-quickstarts) refer the reader elsewhere for how to set up the webhook part. They point to the neighboring Managed Agents quickstart at the relative path `../slack`, which has the webhook pattern.